A developer reviewing his own diff for anthropics/anthropic-sdk-csharp, the official C# SDK for the Claude API, finds two annoyances. The formatter complains about a file's line endings, and his editor has made small changes he never asked for.

Per the repository's CLAUDE.md, `.cs` files use CRLF line endings, as set in `.editorconfig`. The csharpier tool flags files with LF endings, which occasionally arrive via codegen, and one command fixes them:

```bash
./scripts/format
```

The editor's changes are what the guide calls IDE churn: `.sln` header rewrites, added `this.` qualifiers, editor-specific `.gitignore` entries and whitespace-only diffs. These are best reverted before committing.